**Q: I have a PreToolUse hook matching `Read` in Claude Code, but when I mention a file with `@` in my prompt, the contents go in and the hook stays silent. How do I keep certain paths out?**

That silence is the default behavior. Claude Code inserts the contents of `@`-referenced files while it builds the prompt, with no tool call involved. PreToolUse fires only when Claude calls a tool, so no PreToolUse hook runs for those files, including hooks that match `Read`.

To block specific paths from `@` references, add a `Read` deny rule for them. To turn the insertion off altogether, set `CLAUDE_CODE_DISABLE_FILE_MENTIONS=1` in your shell, user settings, or managed settings. That variable requires Claude Code v2.1.299 or later and is ignored in project and local settings.